**Binder Gauntlet Route B: cluster requirements**

Route B is the scale-out path in Binder Gauntlet, Anthropic's skill for de novo miniprotein binder design, in which GPU steps are submitted as batch jobs to a cluster. It needs one of two environments. The first is a Kubernetes namespace with a GPU node pool, where the user can create Jobs, Pods and a PersistentVolumeClaim. The second is a Slurm partition with GPUs. Cluster-admin rights are not required, and the file `cluster/README.md` gives the exact requirements.